Collecting software bills of materials (SBOMs), maintaining a process for updates and handling vulnerabilities are security tasks for a team that manages local Model Context Protocol (MCP) servers. They often count a second time, toward compliance, because regulators of the software supply chain expect exactly these practices more and more. Administrators should keep their regulatory context in view, and the EU Cyber Resilience Act is one such regulation.